Leaving a location out of a containment plan makes readers take it as "no parts there," when the truth may be "nobody has checked." To prevent that misreading, each nonconformance report (NCR) covers five places, zero quantities included. From most urgent to least they are `installed_at_customer`, `at_customer`, `in_transit`, `wip_at_machine` and `finished_goods`, an order that runs roughly opposite to ease of access. The rule is part of the `ncr-writeup` skill in Anthropic's Claude for Manufacturing plugin.